An application that runs on `claude-sonnet-4-6` or `claude-haiku-4-5-20251001` can send a plain JSON schema, from a file, an OpenAPI spec or runtime code, and receive a reply that follows it. So can one on any of four Opus models: `claude-opus-4-5-20251101`, `claude-opus-4-6`, `claude-opus-4-7` or `claude-opus-4-8`. These six are the Claude 4-generation models supported for structured outputs with a raw JSON schema.